A furniture retailer runs a Claude Console organization, and its analyst tries to split usage by Slack channel. The call succeeds, yet the channel field is empty everywhere.

In the beta Usage and Cost Analytics API, availability of a dimension (an attribute to group or filter by) depends on the organization type:

- `model` and `actor` are among those that apply to every organization.
- `api_key_id` is one that applies only to Claude Console organizations.
- `slack_channel_id` is one that applies only to Claude Enterprise organizations.

When a dimension doesn't apply, every row shows `null` for it and its filter matches nothing. That explains the retailer's result, and grouping by `api_key_id` or `actor` would suit its organization instead.

A few dimensions fail with an error rather than staying silent: `rbac_group_id`, `organization_id`, `claude_project_id`, project tags, and chat and session tags.